Kwame is building an internal support agent with the Agent SDK in Python. His company's triage procedures live in a shared checkout outside the agent's project, and he has started writing a startup step that copies them in before each run.

The copy step is unnecessary. The procedures are skills, folders containing a `SKILL.md` file, and the Agent SDK can add the directory that holds them. The option is `add_dirs` in Python and `additionalDirectories` in TypeScript. The SDK passes these directories to Claude Code as `--add-dir`, so they load exactly as they would with that flag: Claude Code picks up the directory's `.claude/skills/`, `.claude/commands/` and `.claude/agents/`.

Kwame lists the shared checkout in `add_dirs`. The loads depend on the `project` setting source, which is on by default, and a `strictPluginOnlyCustomization` policy, bare mode, or `--safe-mode` restricts them further.